`budget_tokens` belongs to extended thinking, the manual thinking mode found on earlier Claude models. Claude Mythos 5.1, Claude Fable 5.2, Claude Opus 5.6, Claude Sonnet 5.6 and Claude Haiku 5.5 are listed with a different mode, adaptive thinking. There the model picks how much to think, and the effort parameter steers the choice. The first four have adaptive thinking always on; Claude Haiku 5.5 is listed simply as adaptive.